# Lint rules for server-side fallback configuration

These rules catch mistakes before a request reaches the Claude API. They apply to server-side fallback (beta), where the `fallbacks` field names what to try after a safety classifier's refusal.

**FB1: unknown beta.** Fail unless the header is `server-side-fallback-2026-07-01` or `server-side-fallback-2026-06-01`. Any other `server-side-fallback` value makes `fallbacks` return a 400 error.

**FB2: `"default"` on the older beta.** Fail when `"default"` is paired with `server-side-fallback-2026-06-01`, which takes lists only and returns a 400 error. The `2026-07-01` header takes both forms.

**FB3: unsupported model.** Warn when the requested model is outside the ten that support the feature: `claude-sonnet-5-6`, `claude-sonnet-5-5`, `claude-opus-5-6`, `claude-opus-5-5`, `claude-opus-5`, `claude-mythos-5-2`, `claude-mythos-5-1`, `claude-fable-5-2`, `claude-fable-5-1`, and `claude-fable-5`.

**FB4: list length.** Fail on an empty list or on more than three entries. The API allows 1 to 3 and returns a 400 error otherwise.

**FB5: repeats.** Resolve aliases, then fail if an entry equals the requested model or another entry. Listing a model twice can't buy a retry, and each entry gets one attempt, in order.

**FB6: permitted targets.** Fail if an entry isn't one of the requested model's permitted fallback models.

**FB7: accidental nulls.** Under `server-side-fallback-2026-07-01`, flag serializers that write unset fields as `null`. They clear the request's `thinking`, `speed`, effort, and task budget on all entries. Requests built by the SDK pass, because it omits unset fields.

**FB8: wrong destination.** Fail if `fallbacks` appears in a batch processing or token counting payload, as neither accepts it. For counting, suggest one count for each model ID.

**FB9: middleware.** Fail if the SDK client also uses client-side fallback. The SDK raises an error, and the fix is a client with no middleware.